**What fundraising data Claude can reach**

Only the data visible to the connected account is available to Claude, because the permissions already set on that account continue to apply. Within that boundary, answers are drawn straight from live fundraising data. This is how the Claude marketplace listing describes access for the Givebutter app, the connection between Claude and a nonprofit's account on the Givebutter fundraising and donor management platform.